**Q: The diligence memo from ip-legal has lines for "DJ-plaintiff risk" and "Relationship risk." What do those measure?**

In the `/ip-legal:cease-desist` skill from Anthropic's claude-for-legal repository, DJ stands for declaratory judgment. DJ-plaintiff risk asks whether the counterparty is likely to welcome a cease-and-desist letter as an invitation to file a DJ action in a forum of its choosing, given its size, IP portfolio, litigation history, counsel and forum. The rating is high, medium or low, with a one-sentence reason. Relationship risk asks whether the sender is the counterparty's customer, whether the two share investors, and whether the counterparty is a potential acquirer or partner. The "Not a customer" confirmation is pulled from the practice profile, and anything else is flagged.